The minimal plugin pattern, as the plugin-structure skill in Anthropic's plugin-dev plugin defines it, is a Claude Code plugin made of a single command with no dependencies. It has two files. The manifest, `.claude-plugin/plugin.json`, contains just the `name` field, and one command file sits in `commands/`. In the skill's example the plugin directory is `my-plugin/` and the command file is `commands/hello.md`. A manifest holding only the name has this form:

```json
{
  "name": "plugin-name"
}
```